**Making an animated explainer as MP4 with Claude**

A user who wants their content turned into an animated walkthrough, chart or explainer, delivered as an MP4 video file, can create a Claude artifact from the Motion template, which is in beta. Only Team and Enterprise plans include it. Team organizations have it enabled from the start, while an Enterprise organization begins with Motion disabled, so an admin has to turn it on in the Artifacts settings first.